Can a client send a second event while a Claude Managed Agents agent is still busy with the first? In general yes, with no waiting for a reply or a status change. Only settle events (for example `user.custom_tool_result` or `user.tool_confirmation`) get through when the session is paused at its budget (`budget_reached`) or is waiting on the client (`stop_reason: requires_action`), although async tools usually let a `user.message` through in the latter state. Otherwise, whatever is passed to `client.beta.sessions.events.send()` is queued on the server and handled in order.